Six months ago, a legal-research startup confirmed that Claude was reusing its long instruction block, ticked the box and moved on. Dozens of edits later, cost per query has crept up and nobody can say when it started.

Prompt caching needs more than a one-time check, and three practices keep it healthy. The first is to re-verify cache health after every change, not just at setup, which would have tied the increase to a particular edit. The second is to know what a healthy cache loop looks like in the usage fields, where `cache_read_input_tokens` should be nonzero in responses. The third applies when cache reads drop: hunt down the specific invalidator, the thing that broke the cache. Dynamic content in the cached prefix, a model change, and a mid-conversation change of top-level effort on the Messages API are all candidates.